**My manager wants a yes or no on project tagging by Friday. Where do I look?**

*We're a Claude Enterprise customer. Before I estimate the work for automated cost labels on claude.ai projects, I have to confirm that we can use the API at all.*

Read the Claude Help Center article titled "Track spend by cost code with project tags":

https://support.claude.com/en/articles/18251257-track-spend-by-cost-code-with-project-tags

That article is the place to find out whether your organization is eligible for the Admin API for project tags, the beta API that lets your systems put labels like `cost_code` on claude.ai projects. Being on Claude Enterprise is necessary, but access is limited to eligible Enterprise organizations, so check before you answer. If the article shows that you qualify, no activation step needs to go into your estimate.